What did you free up, and what did you do with it? Jamf, the Apple device management and security company, planned to put that question to each team at the close of the year, according to Anthropic's customer story on its Claude Enterprise rollout. The program was described as cultivating "a completely different mindset," one that goes beyond "go use a new tool" to "thinking differently about how you work, and what your time is actually for." Those words came from Jamf's Senior Director of Information Technology, Melissa Dunham.